Tomás is writing a deployment script that rewrites the description of a logistics agent each time a release ships. His company uses Claude Platform on AWS, and his config file holds a single fixed host name with no place for a region.

For the Managed Agents Update Agent call on Claude Platform on AWS, the AWS region sits inside the host name itself. The request is a POST to:

```
https://aws-external-anthropic.$AWS_REGION.api.aws/v1/agents/$AGENT_ID
```

Here `$AWS_REGION` is the AWS region and `$AGENT_ID` is the unique identifier of the agent being changed. Tomás turns his fixed host into a template and fills in the region when the script runs. The path after the host, `/v1/agents/$AGENT_ID`, matches the direct Claude API, and the call still carries the beta header `anthropic-beta: managed-agents-2026-04-01`.